A bookkeeper helping a client adopt Claude for marketing planning wants to know what mistakes the tool has been told to watch for before she trusts its advice on what to promote. The answer is in the gotchas reference of the content-strategy skill, part of Anthropic's Small Business plugin in the anthropics/knowledge-work-plugins GitHub repository. It covers seven pitfalls. Five concern reading sales data: confusing correlation with causation, ignoring low-velocity, high-margin products, using seasonal benchmarks that don't fit the niche, missing the composite picture of "what's selling," and not accounting for inventory constraints. Two concern connectors: a QuickBooks profile that isn't set up before first use, and PayPal rate-limiting on repeated calls. Each pitfall comes with a reason it matters and a contrasting bad and good example.